Slowness and disconnection carry different consequences for an AI security server under Claude Enterprise Inference hooks. If the hostname won't resolve, points to a private address, the connection is reset or refused, or TLS negotiation fails, no full answer arrives and the circuit breaker (the safeguard that halts enforcement) takes no notice. That case is `DlpWebhookTransportError`. If the server simply misses the timeout you configured for a verdict, the failure adds toward tripping the breaker unless you are in shadow mode. That one is `DlpWebhookTimeoutError`.